**Q: My Managed Agents session emitted `span.outcome_evaluation_start` a while ago and I haven't seen the end event. Is the grader hung, or just slow?**

Check for `span.outcome_evaluation_ongoing` events. In Managed Agents sessions (a beta API), this event is a periodic heartbeat emitted while an outcome evaluation cycle is in progress, which is the stretch between `span.outcome_evaluation_start` and its matching `span.outcome_evaluation_end`. Its purpose is exactly your question: telling "evaluation is actively running" apart from "evaluation is stuck." Each heartbeat carries an `iteration` number and the `outcome_id` of the outcome being evaluated, so you can tie it to the right cycle, plus a `processed_at` timestamp showing when the heartbeat was emitted. List Events (`GET /v1/sessions/{session_id}/events`) can filter for it with `types[]`.